**Will our service account key die when its creator is removed?**

*The engineer who created our service account's Claude API key is being removed. I assume every key she made stops working, including that one?*

No. A service account key keeps working even when the user who created it is removed. What matters for that key is the service account's own membership: the key stops working in a Claude Platform workspace shortly after the service account is removed from that workspace.

Her personal key follows the parallel rule. Once she is removed from a workspace, it stops working there shortly afterwards. Anything running on her personal key in that workspace will lose access, while workloads on the service account key continue.